**Worked example: reading one local session and its transcript**

Suppose a developer working with Anthropic's Compliance API already holds the identifier of a local session and wants both the session and its transcript. A local session, in this API, is one that a user ran in a Claude app on their own computer while signed in with their organization account. The job takes two requests, and both put the identifier where `{local_session_id}` appears.

Step one fetches the session itself:

```
GET /v1/compliance/apps/sessions/local/{local_session_id}
```

This endpoint retrieves exactly one local session. The API defines a `LocalRetrieveResponse` object that describes such a session, and its counterpart `LocalListResponse` is described in the same words, so both objects refer to the same kind of session.

Step two reads the transcript. The developer keeps the same path and appends `/messages`:

```
GET /v1/compliance/apps/sessions/local/{local_session_id}/messages
```

The operation is titled "Retrieve local session messages", and it reads the transcript of one local session. Its default ordering is oldest-first. A developer who prints the messages in that default order therefore sees the earliest one at the top and the most recent at the bottom.

Since each of these two paths names a single session, reading the transcripts of two different local sessions means calling the messages endpoint twice, once with each identifier.